**Our MCP working group's charter was accepted a while ago, and now the scope needs updating. I figured we could just edit the text and move on. Is there more to it?**

There are two more requirements. Any later change to the charter of a Model Context Protocol (MCP) working group or interest group follows the "Amending or retiring a group" process. The change also adds a row to the Changelog in the charter.

For your scope update, that means editing `docs/community/working-groups/<name>.mdx` under the amendment process and including a new Changelog row for the change. Changing the charter template that all groups follow is a different matter, which takes a Process SEP (Specification Enhancement Proposal).